The log message "Failed to archive:" in the email-agent demo of Anthropic's claude-agent-sdk-demos repository means that one of three calls threw an error while a newsletter was being handled: `context.archiveEmail`, `context.markAsRead` or `context.notify`. A single try/catch block surrounds them, and its catch clause runs `console.error("Failed to archive:", error)`. This error handling belongs to `auto_archive_newsletters`, an example TypeScript listener, which is a script that runs when an event such as `email_received` occurs.